The competitive-brief skill, part of the product-management plugin in Anthropic's knowledge-work-plugins repository, suggests five common axes for a landscape map, which positions competitors on meaningful dimensions. They are breadth vs depth (suite vs point solution), SMB vs enterprise (market segment focus), self-serve vs sales-led (go-to-market approach), simple vs powerful (product complexity), and horizontal vs vertical (general purpose vs industry-specific). The skill advises picking whichever axes expose strategic positioning differences relevant to the market in question, reasoning that "The right axes make competitive dynamics visible."